**The guest mode UI pattern**

The UI pattern in the Zoom plugin's guest mode example, from Anthropic's `knowledge-work-plugins` repository, has three tiers for a Zoom App. `showGuestView` renders read-only or minimal content and an authorize button. `showLimitedApp` shows more content than guests get, still restricted, with its own authorize button. `showFullApp` makes all features available. The guest tier looks like this:

```javascript
function showGuestView() {
  document.getElementById('app').innerHTML = `
    <h2>Welcome, Guest!</h2>
    <p>You're viewing this app as a guest. Authorize to unlock all features.</p>
    <div id="limited-content">
      <!-- Show read-only or minimal content -->
    </div>
    <button id="authorize-btn">Authorize App</button>
  `;
}
```